A board member at a mid-sized software firm asks why the security team wants to rewrite its priorities and its performance measures this year. The old ones seemed to work, so what changed?

Anthropic's description of its webinar "The State of Cybersecurity: What Frontier AI Changes for Security Leaders," scheduled for Nov 5, 2026, offers a reason. In Anthropic's words, "Attackers now use AI to find and exploit software vulnerabilities, and security teams are under pressure to find and fix them sooner." A vulnerability is a flaw in software that an attacker can take advantage of. Anthropic says this shift changes two things about security programs: how they set priorities and how they measure their teams. On that account, the team's request follows from attackers adopting AI and from the resulting pressure to fix flaws earlier.